An integration engineer is writing a step that picks up part estimates downstream. In one run, the chat history has someone saying "looks good," and the file arrived right after the review meeting. He wonders whether that is enough to treat the model as signed off.

It is not. In Anthropic's claude-for-manufacturing plugin, handoff contracts define the shape one skill emits and another consumes. Per rule 8 of those contracts, a consumer of the geometry estimate reads the approval state from the `approval` fields rather than inferring approval from context.

His code should therefore check `approval.status`, which holds `draft`, `confirmed` or `declined`. The skill that built the model always emits `draft`, and only the estimator moves it, at the Gate 3 review. If the field still reads `draft`, the model is unconfirmed, however the surrounding conversation sounded.